**Q: Small Business plugin, hiring-screener onboarding checklist: what's listed for pay and for getting the person set up with access?**

Those are two of the six groups in the checklist that Anthropic's hiring-screener skill has Claude generate once the owner picks a hire.

The payroll and benefits group covers the employee record, pay rate, pay schedule, classification, tax withholding, benefits enrollment along with its deadline, and the start of PTO (paid time off) accrual.

The access and accounts group is both digital and physical. It covers email, phone, any software the hire needs, building or shop keys, the alarm code, vehicle assignment, and the fuel card.